**Q: Architect here, mapping Claude API credentials for four places: developer machines, CI, a mobile app, and one legacy server. What's the deciding rule?**

Decide by where the code runs.

- **Developer machines:** CLI sign-in with the `ant` command-line tool, for your own computer as you work.
- **CI, or a server or cluster with an identity provider:** Workload Identity Federation. An identity provider is a service that gives the workload a signed token saying what it is, as GitHub Actions and Kubernetes do.
- **iOS or macOS app:** App Attest, which lets the app call Claude straight from the device.
- **Server with no identity provider, or a tool that asks for a key:** a Developer API key.

For the legacy server, the question is whether its host issues such a token. Without one, use the key.